**Our internal service checks for Anthropic-signed agent grants. Does that check still pass on self-hosted?**
*With hosted Claude Managed Agents we rely on workload authorization grants, which Anthropic signs, and we're now moving to our own server.*

That check has nothing to match after the move. Workload authorization grants signed by Anthropic aren't available on a self-hosted Claude Managed Agents server. The server acts as its own token issuer instead, and the replacement is to have it sign a token for each agent. Tokens your agents present will therefore come from your server, so any logic that expects Anthropic as the signer needs to change before you switch over.